`claude-ssh-askpass.exe`, `claude-ssh-broker.exe`, and `claude-ssh-proxy.exe` are helper programs that Claude Desktop on third-party (3P) uses for SSH remote sessions on Windows. They are in the installed app's `resources` folder. If endpoint security software blocks one after a Claude Desktop update, have it trust the publisher `Anthropic, PBC`. Software that matches certificates needs the certificate exported from the programs' signatures, with its SHA-1 thumbprint checked against `60C2D9C51F09822FFF4F194DE9EEDB67451292D1` (issued October 2026) or `0D7581D2C51C59DF686C3000C70BF543F9F6C6CB` (issued October 2025). Don't match by path or file hash; both change with each update.